A university is moving one building under a different campus in its meeting-room records. Hana, the facilities programmer, must list the sites, read one site's details, edit them and reassign its parent. How many permissions does that take?

Three scopes cover the four calls. The Zoom plugin's granular OAuth scopes reference, in Anthropic's `knowledge-work-plugins` repository, gives these permission strings for Zoom Rooms, each also listed with `:master` in place of `:admin`:

| Endpoint | Scope |
|---|---|
| List Zoom Room locations | `zoom_rooms:read:list_locations:admin` |
| Get Zoom Room location profile | `zoom_rooms:read:location:admin` |
| Update Zoom Room location profile | `zoom_rooms:update:location:admin` |
| Change the assigned parent location | `zoom_rooms:update:location:admin` |

The profile update and the parent change share one update scope. The two reads are separate: listing uses `list_locations`, while fetching one profile uses `location`. Hana therefore needs both read scopes and the single update scope.